**A yellow-marked copy for the board meeting**

Before each meeting, the treasurer of a housing cooperative prints the auditor's PDF and marks by hand the lines behind Claude's summary. A member who knows Python offers to automate it.

Claude API citations for PDFs (type `page_location`) give page numbers and the quoted `cited_text`, with no position on the page. PyMuPDF, a third-party library imported as `fitz`, finds the text and marks it. For each match from `search_for`, the code adds a highlight annotation, sets the stroke color to `(1, 1, 0)` for yellow, and calls `update()`:

```python
import fitz

doc = fitz.open(pdf_path)
for citation in pdf_citations:
    text_to_find = citation.cited_text.replace("\u0002", "")
    for page_num in range(citation.start_page_number - 1, citation.end_page_number - 1):
        page = doc[page_num]
        text_instances = page.search_for(text_to_find.strip())
        for inst in text_instances:
            highlight = page.add_highlight_annot(inst)
            highlight.set_colors({"stroke": (1, 1, 0)})
            highlight.update()
doc.save(output_pdf_path)
doc.close()
```

The list `pdf_citations` holds the citations collected from the response. A page where the search finds nothing stays unmarked.